**Shared values versus secrets in a Slack channel**

A value that all of a channel's `@Claude` sessions should read belongs on the environment those sessions run on, where an admin defines it. Individuals can't keep a customized environment of their own. Anything placed there is visible to each session using the environment, which is why secrets should go into admin-added connections. For non-secret values, this shared mechanism is Claude Tag's counterpart to the environment variables a Claude Code user sets locally.